New governance questions arise when AI adoption spreads organically, even though that kind of spread is desirable. An organization used to worrying about projects that fail then has to think about "what if something does work." This view comes from Kristy Crabtree, who leads technology for programs globally at the International Rescue Committee (IRC) and was speaking about the IRC's pilot of Claude-built health dashboards in Burkina Faso. According to her, the IRC is handling the governance questions at two levels: centrally, and inside its local programs.